Apify, in the words of its Claude marketplace listing, "is the world's largest marketplace of tools for web scraping, crawling, data extraction, and web automation." The ranking as the world's largest is the listing's own claim about Apify. That description names four kinds of work that the tools cover: scraping the web, crawling it, extracting data and automating tasks on the web.